Stale keys, gaps in ownership, and agent activity among the non-human identities (NHI) that power Claude usage are surfaced by Token Security, which discovers, governs, and secures those identities through the Claude Compliance API. Standing privilege is the target of a different integration on the same API. It finds Claude Enterprise users, links AI agents to the identities of their owners, gives each a blast radius score, and flags privilege that can shift to just-in-time access. That second integration is Venice.